**Skipping the reverse engineering**

Late one evening, the developer of an astronomy-club newsletter tool is pasting screenshots from forums into a document, trying to reconstruct the standing instructions that Claude Fable 5 follows when people chat with it on claude.ai. The fragments contradict each other, and none says which model it came from.

Those standing instructions are called a system prompt, and the one for Claude Fable 5 is published. It sits in the Claude Platform release notes at https://platform.claude.com/docs/en/release-notes/system-prompts/overview#claude-fable-5, where the ending of the address points to the Claude Fable 5 entry.

The scope matters. The text is the system prompt that Claude Fable 5 uses on claude.ai and in the Claude apps, so she reads it as a description of those products and of that model. She deletes the screenshot collection and bookmarks the link instead.